**Q: I figured I could grab the media stream right after initializing my Zoom Video SDK client, so it's ready before the user enters the session. That's fine, isn't it?**

No. According to the session join pattern example in the partner-built Zoom plugin (anthropics/knowledge-work-plugins repository), `client.getMediaStream()` in the Zoom Video SDK for web must only be called after `client.join()` has completed. Finishing `init()` is not enough. The example's key point on stream timing reads: "ONLY call `getMediaStream()` after `join()` completes". In code, await the join and fetch the stream on the following line:

```javascript
await client.join(topic, signature, userName);
const mediaStream = client.getMediaStream();
```

Here `topic` is the session name, `signature` is the Video SDK JWT from your server, and `userName` is the display name.